**Blocking Claude Mobile apps for every user**

A block on Claude Mobile apps that covers everyone in a Team or Enterprise organization, including the owners, can take up to 15 minutes to apply, and some already open activity may run past that. Adding or tightening such a block requires a confirmation step. To make the change, open Organization settings > Capabilities > Claude mobile apps and pick an option under Mobile app restriction.